**Glossary: Claude on Google Cloud**

**Claude Models on Google Cloud (Anthropic managed).** The Claude API as operated by Anthropic, reached through a Google Cloud project. Callers authenticate with Google credentials, Google Cloud IAM decides who has access, and charges are billed through Google Cloud Marketplace. Request bodies, streaming, responses and the `anthropic-version` and `anthropic-beta` headers are those of the Claude API. The URL is different.

**Claude Models on Google Cloud (Google managed).** The current name for Claude on Vertex AI, which Google operates. It belongs to Google Cloud's Agent Platform and is a separate offering, with endpoints, a request format and a feature set of its own.

**Claude Models on Google Cloud.** An umbrella name. With no parenthetical it covers both offerings above, so it cannot tell a reader which one a project uses. Plain "Google Cloud" is just as ambiguous.

**`AnthropicVertex`.** The SDK client for the Google managed offering. More generally, a client name containing `Vertex` (`vertex` in Go) points to Vertex AI.

**`GoogleCloud` in a client name.** The marker of the Anthropic managed offering, spelled `googlecloud` in Go. These SDK clients are in beta.

**`roles/claude.admin`, `roles/claude.user`, `roles/claude.viewer`.** The IAM roles that go with the Anthropic managed offering. Projects that use Claude on Vertex AI rely on Google's own roles for Vertex AI instead.

**Operator.** The company that runs the service, and the meaning of the parenthetical in each name: Anthropic for the Anthropic managed offering, Google for Vertex AI.